Code that inspects only finished runs will miss every start refused for hitting the open-run limit in Claude Managed Agents (beta). Suppose a client counts dynamic workflow failures by reading `result.error` from each `workflow_run.status_ended` event. A start rejected at the limit (by default, 10 open runs) never became a run, so no ended event describes it and the count skips it. To catch these refusals, the client also has to handle `workflow_run.error`, which is the sole event whose error can have the type `max_workflow_runs_error`.